# Questions and answers: reading data from Zoom Video SDK live transcription on Windows

These answers draw on the live transcription guide and C++ example in the partner-built Zoom plugin, which lives in the anthropics/knowledge-work-plugins GitHub repository and covers the Zoom Video SDK for Windows.

**What object carries a caption?** A caption is delivered as an `ILiveTranscriptionMessageInfo`, for which the guide documents five methods.

**How do I get the words and the speaker?** The transcribed text comes from `getMessageContent()` as a `const zchar_t*`. The speaker comes from `getSpeaker()` as an `IZoomVideoSDKUser*`. The example checks both pointers before using them:

```cpp
IZoomVideoSDKUser* speaker = info->getSpeaker();
if (speaker) {
    msg.speakerName = speaker->getUserName();
}

const zchar_t* text = info->getMessageContent();
if (text) {
    msg.text = text;
}
```

**What metadata is available?** `getTimeStamp()` gives the message's timestamp as an `unsigned long long`, and `getMessageID()` gives its unique ID as a `const zchar_t*`. Whether the message is interim or final is reported by `getMessageType()`, whose return type is `ZoomVideoSDKLiveTranscriptionOperationType`.

**Can interim text be treated as settled?** It cannot. The guide's note reads: "Interim results allow real-time display but may be revised."

**How do I find out which languages are offered?** The example's `TranscriptionManager` wrapper class has a `GetAvailableLanguages()` method. The example iterates over its result and prints two values per language, the ID from `getLTTLanguageID()` and the name from `getLTTLanguageName()`:

```cpp
auto languages = transcriptionManager->GetAvailableLanguages();
for (auto lang : languages) {
    std::wcout << lang->getLTTLanguageID() << L": " 
               << lang->getLTTLanguageName() << std::endl;
}
```